**Q: We already have a heavy agent with tools built on AWS. Has anyone reported what migrating one to Claude Managed Agents for Amazon Bedrock cost them in time, accuracy or spend?**

A: One customer quoted in Anthropic's public preview announcement described such a migration: "We moved Discovery, one of our most demanding agents, onto Claude Managed Agents for Amazon Bedrock in a few days. We were able to keep every tool we have already built on AWS, and matched its accuracy at 41% lower model cost with every session leaving a trail in AWS CloudTrail." These results, including the 41% figure for model cost, are that customer's own report about a single agent, Discovery.